Switching to `us-east5`, or to any other region shown in the Claude Console's **Connect storage** dialog, clears one kind of failure when registering a Google Cloud bucket for Enterprise Frontier Safeguards (beta) customer-owned storage. That failure is reported as `unsupported_region`. A different one calls for your Anthropic account team, because your organization can't use Google Cloud Storage for this feature; its code is `provider_not_allowed`. Read `error.details.error_code` on the failed Admin API request to tell them apart.